Jonas leads a data team whose requests often need a Python or JavaScript library that isn't pre-installed where Claude runs code. The owner of their Claude Enterprise organization refuses to grant open internet access, so Jonas looks for a middle position to propose.

That middle position exists for code execution and file creation. On Team and Enterprise plans, an owner can select **Allow network egress to package managers only** in **Organization settings > Capabilities**. Claude can then reach approved package managers, such as npm, PyPI and GitHub, to install the software packages a task requires.

The option balances functionality with security. Jonas should mention the trade-off in his proposal too: with access restricted to package managers, some advanced features may be limited.